Amara, a freelance developer building a scheduling agent for a dance studio, hits an error that matches none of the Agent SDK troubleshooting entries. Her draft message asking for help says only that it broke after lunch.

The place for such an error is the GitHub repository of the SDK she uses, where she can check the open issues or file a new one:

- TypeScript: https://github.com/anthropics/claude-agent-sdk-typescript/issues
- Python: https://github.com/anthropics/claude-agent-sdk-python/issues

Her agent is written in Python, so she goes to anthropics/claude-agent-sdk-python and looks through the open issues for her error. If nothing matches, she files a new issue. A report should include two things that her draft lacked: the full error text and the SDK version she is running. A TypeScript developer would do the same in anthropics/claude-agent-sdk-typescript.